The printer needs an auction house's catalog by evening, and a script is still writing lot descriptions through the Claude API one lot at a time. At that pace it will miss the cutoff.

A job that must finish sooner has two levers. The first is concurrency: the lots are independent tasks, so the script can send their requests at the same time. Once it does, rate limits become the bound on how fast the job can go. The second is packing several items into one request, for example a handful of lots per call.

Packing changes what the model reads, because each request now holds several lots where it used to hold one. The developer runs the packed version against the project's eval; without an eval, packing remains a proposal and its timing is labeled "quality not checked."